Every millisecond that your AI security server takes to answer is added to each governed request in the organization, so verdict speed matters and a load test belongs before any rollout to a large organization. Shadow mode doesn't remove two of the waits: checked uploads still hold for a verdict when file checks are on, and responses that produce a tool call frame still hold when **Validate tool calls** is on. This is the latency cost of Inference hooks enforcement, available only on Claude Enterprise.